Priya is building a browser tutoring tool where students type questions during a live video lesson, and she needs each new line to appear in a side panel with its author's name. In the Zoom Video SDK for Web, the `chat-on-message` event fires whenever a chat message is received. Its payload, the object passed to the handler, holds five fields: `sender`, `receiver`, `message`, `timestamp` and `id`. The author's name sits one level down, so it is read as `sender.name`. The event-handling guide in the Zoom plugin for Claude registers the listener with `client.on`:

```javascript
client.on('chat-on-message', (payload) => {
  const { sender, receiver, message, timestamp, id } = payload;
  
  console.log(`[${sender.name}]: ${message}`);
  addChatMessage(payload);
});
```

The handler logs the name and text, then passes the whole payload to `addChatMessage`, where Priya's panel code belongs.